**Questions and answers on Anthropic's large-codebase guidance for Claude Code**

*Where does the guidance come from?*
It appears in "How Claude Code works in large codebases: Best practices and where to start," dated May 14, 2026. The article is part of a new series called "Claude Code at scale," which covers best practices for engineering organizations building with Claude Code at enterprise scale. It holds that the most successful deployments have recognizable patterns in common, in their configurations, their tooling and their org structure.

*Does "large codebase" mean only a giant monorepo?*
No. Anthropic applies the phrase to monorepos with millions of lines, to legacy systems built over decades, to dozens of microservices kept in separate repositories, and to any combination of those.

*Are languages like C or PHP included?*
Yes. The definition extends to languages that teams don't always associate with AI coding tools, such as C, C++, C#, Java and PHP. Anthropic's claim is that Claude Code performs better in those cases than most teams expect, particularly as of model releases that were recent when the article appeared.

*Has anyone done special preparation for C and C++?*
One enterprise software company that Anthropic worked with did. Before rolling out Claude Code, it deployed language server protocol (LSP) integrations, which supply IDE-style code navigation, across the whole organization, specifically so that C and C++ navigation would be reliable at scale.

*What does Anthropic say about tools that index the codebase?*
RAG-powered AI coding tools embed the whole codebase and retrieve relevant chunks when a query arrives. Anthropic says they can fail at large scale because embedding pipelines fall behind active teams. Retrieval may then surface a function that was renamed two weeks earlier or a module removed in the last sprint, with no indication that either is out of date.